Sessions and carts get divided between processes, without any error, when a commerce agent built on the `anthropics/commerce-agents` reference code runs with two workers too early. The safe setup is one worker until durable replacements exist for session storage, carts and merchant changes. The cause is three components that keep their data in a single process's memory: the reference `SessionStore`, the carts in the mock backends, and `ChangeLedger`. The warning appears in the `/scaffold-commerce-agent` command of the commerce-builder plugin.